**Q: What should the agent get right each time it offers an action button in the Claude Agent SDK email-agent demo? Can it skip a parameter or two if the label is clear?**

It shouldn't skip required ones. The system prompt guidelines in the demo's Actions Specification (v2) set three expectations that apply here for an action instance, which is a template filled in for one case.

First, use the correct template by matching it to the specific operation needed. Second, validate parameters: everything that the template's schema marks as required must be provided. Third, give rich context by including a description with full details about what the action does. In the payment reminder example, the template is `send_payment_reminder_acme` and the description reads "Invoice #2024-001 ($5,000) is 15 days past due".